A developer's data-cleaning agent writes shell commands that contain tabs and exclamation marks, and in her own container image the tabs vanish before the commands run. She uses a self-hosted Claude Managed Agents server. The shell behind the worker's `bash` tool needs settings that make it run each command as written. In a custom sandbox image, they go in the Dockerfile before any `USER` line:

```dockerfile
ENV histchars=
RUN printf '\nset disable-completion on\n' >> /etc/inputrc
ENV INPUTRC=/etc/inputrc TERMINFO=/etc/terminfo HISTFILE=/dev/null
RUN test -r /etc/terminfo/d/dumb
```

An empty `histchars` stops `!` from being treated as a history reference. The `INPUTRC` file turns off completion, which would otherwise consume each tab character. `HISTFILE=/dev/null` means no history file is read or written. `TERMINFO` names the directory holding `d/dumb`; `/etc/terminfo` is right for Alpine with `bash` installed, and other bases differ.